A chief of staff is assembling an executive update and asks an uncomfortable question: what if the analytics agent gave a believable number that was wrong, and no one objected? Anthropic's data team calls this the silent failure mode, and says none of its online validation steps fully catches it. The team uses three mitigations for its Claude analytics agent. A provenance footer on each response shows the source tier, data freshness and model owner. Anything leadership-bound needs explicit human sign-off. A standing eval for each domain's top KPIs sanity-checks against the blessed dashboard daily. Even so, the team wrote in June 2026 that "we don’t have a robust solution yet." Under Anthropic's practice, a number headed for an executive update like this one would need a person's explicit approval.